**Q: Is Anthropic collecting my voice when I talk to Claude? I never agreed to anything.**

If you never opted in, Anthropic is not keeping the audio. Sharing voice recordings with Anthropic is a choice, and it stays off unless you turn it on yourself.

The option covers two kinds of audio: your voice mode conversations with Claude and the prompts you dictate. If you opt in, the recordings you share help Anthropic improve those two features. It is currently offered only in Claude for iOS and Android, on Free, Pro, Max, and Ultra plans. Team and Enterprise plans and organizations with zero data retention (ZDR) don't have it.